**Reaching older or private MCP servers from a Managed Agent**

A team whose MCP server supports only SSE, the deprecated transport, can still connect it to Claude Managed Agents: an automatic fallback handles such servers, while the transport used for remote servers is otherwise streamable HTTP. When the server is private, the feature to ask for is MCP tunnels. Tunnels are in limited research preview, so access has to be requested first.